**Shell scans when Claude Code uses a base URL**

When Claude Code's `/status` output includes a base URL row, a sandboxed Claude Security scan needs that URL along with the provider. Passing it means the host can receive your credential, so for an `Anthropic base URL` row export one issued by that host: an API key goes in `ANTHROPIC_API_KEY`, a bearer token in `ANTHROPIC_AUTH_TOKEN`. A refused URL means moving the scan into a session. The option on the `claude-security` command is `--model-base-url`, as in `--provider anthropic --model-base-url https://models.example.com`.